A customer-support manager, Ruth, has an AI bot answering questions around the clock. It did well in testing, but she has no steady view of how good its answers are now that real customers are using it. She asks her engineer, Omar, whether quality can be watched live.

Omar uses the LaunchDarkly plugin for Claude. Its AgentControl skills, which manage configs for agents, also add online evals with custom LLM-as-a-judge evaluators, meaning evaluators in which a language model does the judging. The plugin's listing gives the purpose: so that users can watch quality in production. With the plugin installed and his LaunchDarkly sign-in complete, Omar gives Claude a request taken from the listing's examples: "Add an online eval to my support-bot agent config." Because the evaluators are custom, Omar and Ruth can set up one for their own bot.